Back from several days of client visits, Arjun has to report on his sales team's progress in an hour. His usual method is to read the shared tracker line by line and message each rep to ask what they finished.

Because the tracker is a shared artifact in Claude, meaning a piece of work Claude built from a chat and shared with teammates, there is a shorter route. A user can always go back to a shared artifact later and ask Claude about it. Arjun finds the tracker in the artifacts tab, which holds the artifacts he made and those shared with him, and asks:

"What did the team get done this week?"

Claude gives him a summary. The artifacts a person can make and share in Claude depend on their plan.